Watching a plugin's `updated_at` will not reveal that its installation setting was changed through the Claude Enterprise Plugins API, because setting one does not alter that timestamp. The Activity Feed is where the change is recorded. A separate condition applies when the setting is aimed at a group: `POST /v1/organizations/plugins/{plugin_id}/installation_settings/{target}` responds with `404` for a group that the organization cannot see. The groups visible to the organization are those returned by `GET /v1/organizations/rbac_groups`.